/cash-flow, a command in the Arfiti plugin for Claude, presents the server's cash flow statement from the Arfiti finance system, including its opening-to-closing cash bridge and its reconciliation verdict. It uses no formatter, so the rows and totals appear exactly as the server returns them. By contrast, the same plugin's /balance-sheet command uses format_balance_sheet.py.